A dog-grooming salon takes bookings through a scheduling app that isn't among the tools the growth report normally draws on. The owner would like those bookings included.

The growth-pulse skill in Anthropic's Small Business plugin describes its named connectors, such as HubSpot, Shopify and Mailchimp, as "the tested paths, not a wall." When an owner wants the flow to use a tool that isn't connected or listed, Claude is told to offer `build-connector`. That skill checks the connector directory first and otherwise connects through Zapier; it never hand-builds against a raw API. Once the connection exists, the scheduling app joins growth-pulse like any other optional connector and falls under the same approval gates.